**Blank rows after a clean batch run**

A team classifies product reviews with a Claude API batch, loads the results into a table, and finds several blank rows even though no result reported an error. Filtering by result type won't isolate the blanks, since a request that Claude declined isn't marked as failed. The team needs to inspect `stop_reason` on each result, pick out the refusals, and resend those requests. The result type to search is `succeeded`, which refused batch requests receive.